`Tag: 9n156` is an error that the Claude Office add-in can show on Outlook for Mac. It means that the host's auth broker can't complete. The Entra app guide in the claude-for-msft-365-install plugin says the cause is almost always a sovereign-cloud account hitting an app that was registered in the commercial cloud, since apps don't replicate across Microsoft national clouds. The guide's fix has two parts: register the app in `portal.azure.us`, the US Government portal, and set the `graph_cloud` key in the add-in's manifest.